# Worked example: refining the `--help` text of an Agent Skill script

An Agent Skill bundles `scripts/process.py`, and an agent learns its interface primarily from `--help`. Here is a solid starting point:

```
Usage: scripts/process.py [OPTIONS] INPUT_FILE

Process input data and produce a summary report.

Options:
  --format FORMAT    Output format: json, csv, table (default: json)
  --output FILE      Write output to FILE instead of stdout
  --verbose          Print progress to stderr

Examples:
  scripts/process.py data.csv
  scripts/process.py --format csv --output report.csv data.csv
```

It contains a brief description, the available flags and usage examples, and little else. Keeping it short matters because the text shares the agent's context window with the rest of its work.

The `--format` line shows two further habits. The flag accepts a closed set of three values, in line with using enums where possible, and input that is ambiguous should be refused with a clear error instead of being guessed at. The default is `json`, a structured format. JSON, CSV and TSV have unambiguous field boundaries, unlike whitespace-aligned tables, and they work for the agent as well as for `jq`, `cut` and `awk` in pipelines.

One addition is worth making. Give different failure types, such as not found, invalid arguments and auth failure, distinct exit codes, and explain them in this help text so that the agent can tell what each code signals.

Suppose the report became large and could not sensibly be paginated. The author could then make `--output` required, accepting either a file name or `-`. Passing `-` is how the agent would explicitly choose stdout.